**Paying for Claude without a card**

A person hoping to pay for Claude Pro, Max, or Ultra with something other than a card can't do so with a web purchase, where a credit card or a debit card is required. The mobile apps follow different rules. Subscribing in Claude for iOS or Claude for Android goes through the Apple App Store or Google Play, and that store decides which payment options are offered.